**Q: Which Compliance API activity shows a repo being put under Claude Code Review?**

That is `claude_code_review_repository_added`, whose object is named `ClaudeCodeReviewRepositoryAdded`. It records that a repository was added to the organization-level Claude Code Review configuration, and it appears in the Claude Compliance API's activity feed. This request lists only those events:

```
GET /v1/compliance/activities?activity_types[]=claude_code_review_repository_added
```

Each one includes `repo_owner` (the GitHub organization or user), `repo_name`, `config_id` for the repository configuration and `trigger_mode` for when code review is triggered. Results are paginated, and a page can hold fewer than `limit` activities while `has_more` is `true`, so keep paging until `has_more` is `false`.